`response.content`, in the Anthropic Python SDK, is the array of blocks from a Claude API reply, including any `thinking` blocks. During tool use with thinking on, the API requires the thinking blocks of the last assistant message to come back with the tool result. Passing the whole array unchanged meets that requirement:

```python
{"role": "assistant", "content": response.content}
```

Blocks whose `thinking` field is empty go back too; that is the `display: "omitted"` default on Claude 4.7 and later models.